**Q:** I read the Linked Identity Terms when we shipped Claude sign-in. Now we're adding "Link your Claude organization". I figure the logo rules I already read cover it?

**A:** They don't; each button in Claude Platform OAuth (beta) has its own document on using the Claude name and logo. The Linked Identity Terms, at anthropic.com/legal/linked-identity-terms, apply to the sign-in button you already shipped. For the Linked billing button, the one labeled "Link your Claude organization", read the Linked Billing Beta Terms at anthropic.com/legal/linked-billing-terms. The identical design of the two buttons doesn't merge those terms. Separately, Claude Platform OAuth as a Beta Service falls under your agreement with Anthropic and the Service Specific Terms.